`claude_code.active_time.total` is the active time metric that Claude Code exports through OpenTelemetry. It accumulates two kinds of time: the time while a user types a prompt in the terminal, and the time spent on CLI processing in the main conversation, such as tool execution and AI response generation. Its `type` attribute tells them apart, with `"user"` marking keyboard interactions and `"cli"` marking tool execution and AI responses.